**Q: I logged in with `ant auth login`, but the `ant` CLI still seems to use some other credential. Why?**

Look for an exported `ANTHROPIC_API_KEY` or `ANTHROPIC_AUTH_TOKEN` in your shell. A stale one is the most common authentication trap with `ant`, Anthropic's command-line tool for the Claude API. Either variable overrides every profile, which is the stored settings and tokens that a login creates. From `ant` 2.17.0 there is one exception: a profile passed explicitly with `--profile` wins over those variables.

The CLI tells you about the override in a note on stderr, which is easy to miss if you redirect that stream. To see which credential source won, run:

```sh
ant auth status
```

Once you unset the stale variable, it no longer outranks your profile.